A trustee on a foundation's technology committee is reading about Claude and asks how access to data is controlled and where the security details are published. Claude for Nonprofits plans include enterprise-grade security and advanced permissions, which help an organization protect who can access its data. Anthropic states that the plans are configurable to meet SOC 2 Type II, ISO 27001, ISO 42001 and CSA Star compliance needs. The wording matters for the trustee's notes: the plans are described as configurable to meet those needs. For further detail, Anthropic directs readers to trust.anthropic.com. The company also says that a nonprofit's data isn't used to train its models by default.